**The Spreadsheet Produced by the /claim-chart Skill**

An element chart breaks a legal claim into its required parts and lines up evidence against each one. The `/claim-chart` skill, part of the litigation-legal plugin in Anthropic's claude-for-legal GitHub repository, writes such charts in markdown and CSV and also as a spreadsheet. Before building the spreadsheet, the skill has Claude ask whether the team works in Excel or Google Sheets. The layout is borrowed from the `tabular-review` skill in the corporate-legal plugin, which supplies the cell-level citation model, the state-based color coding, the `Verified` column and the schema sheet.

Each element gets its own row. When several targets are being compared, there is one row per element × target. Every evidence column is paired with a hidden source column that holds the verbatim quote and its pin cite, meaning the exact location such as a page or a deposition page:line. Excel cell comments, or notes in Sheets, display the quote on hover. Each evidence column also has a `Verified` column that starts blank so that a reviewer can mark it.

Supporting sheets sit beside the main table:

- `_elements` records where the element list came from: a pattern jury instruction (CACI, NYPJI or a federal circuit pattern charge), a statute, a Restatement section, or a patent-claim parse. According to the skill, this sheet makes the chart auditable, because a reader can see the origin of the elements.
- `_gaps` lists every `gap`, `needs-evidence` or `needs-discovery` row along with what is still needed.
- `_claim-parse` (element decomposition) and `_constructions` (disputed terms and assumed constructions) appear only in patent mode.